# Support ticket: "I set `workspace_id`, but Terraform won't switch workspaces"

**Report.** A developer signed in with a login, added a staging workspace ID to the Anthropic Terraform provider block on the Claude API, and got an error instead of a plan.

```hcl
provider "anthropic" {
  organization_id = "00000000-0000-0000-0000-000000000000"
  workspace_id    = "wrkspc_00000000000000000000000"
}
```

**First check: the IDs.** On the Claude API, `organization_id` is mandatory and `workspace_id` is optional, while cloud platforms take other arguments. The organization ID matched the Organization settings page in the Claude Console, and `ant auth status` prints it too. The `wrkspc_...` value matched the Console's Workspaces list.

**Cause.** The argument verifies a workspace and normally doesn't select one. The credential decides where the provider acts, and a disagreement halts the run. A login acts in the workspace chosen at sign-in, or in the organization's default workspace if none was chosen. This developer hadn't picked one.

**Options discussed.**

- Use a login that acts in the staging workspace, so that the check passes.
- Use a Developer API key scoped to staging. Such a key always acts in the workspace it's scoped to.
- Use a personal or service account key scoped to the organization. This is the one case in which `workspace_id` chooses the workspace, and the provider still errors if the key can't use it. With the argument set, the key can also manage the organization resources that accept it. Without it, the key counts as organization-level.

**Option rejected.** The developer proposed a login whose only scope is `org:admin`. That login has no workspace at all. Like an Admin API key, it is an organization-level credential, and a block that uses it can't set `workspace_id`.